**Two destinations, two settings: gateway tokens and telemetry headers in Claude Code**

Claude Code handles authentication to an LLM gateway and authentication to a telemetry backend through separate settings.

For the gateway, the managed key `inferenceIdpOidc` (Claude Code v2.1.347 or later) has developers sign in with their company accounts. A session that uses this sign-in presents one credential to the gateway, the sign-in's token. The developer's API key, auth token, `apiKeyHelper` output, and claude.ai login are not sent there. Two exceptions limit the key's reach. Claude Code disregards it when a variable such as `CLAUDE_CODE_USE_BEDROCK` selects a cloud provider, and Claude Desktop disregards it in favor of an identically named key in its own configuration.

For telemetry, `otelHeadersHelper` serves backends whose tokens rotate. It names a command of your own that generates the headers Claude Code attaches to OpenTelemetry exports over `http/protobuf` or `http/json`. Claude Code runs that command at startup and periodically afterward, and the command must print a JSON object of string header values to stdout. The variable `CLAUDE_CODE_OTEL_HEADERS_HELPER_DEBOUNCE_MS` sets the refresh interval.

```json
{
  "otelHeadersHelper": "/bin/generate_otel_headers.sh"
}
```

The two keys also differ in form and placement. `inferenceIdpOidc` is an object that Claude Code reads only from `managed-settings.json`, the macOS plist, or the Windows HKLM registry. `otelHeadersHelper` is a string, either an executable path or a shell command line, and it works in any settings file: user, project, local, or managed. Both are unset by default.